The workspace endpoints in the Claude API's beta Organization group are List Workspaces, Create Workspace, Get Workspace, Update Workspace and Archive Workspace. Listing and creating use the collection path, getting and updating use the path with a `workspace_id`, and archiving adds an `/archive` suffix and is a `POST`.

```
GET  /v1/organizations/workspaces
POST /v1/organizations/workspaces
GET  /v1/organizations/workspaces/{workspace_id}
POST /v1/organizations/workspaces/{workspace_id}
POST /v1/organizations/workspaces/{workspace_id}/archive
```